**Inserting a user's saved plugin setting into a Claude Code component**

To put a value that the user entered at a plugin's configuration prompt into an MCP server config, an LSP server config, an exec-form hook's `args`, or the content of a skill or agent, write `${user_config.KEY}`. An option named `api_endpoint` in the manifest's `userConfig` block is referenced as `${user_config.api_endpoint}`. A token marked `"sensitive": true` never appears in skill or agent content this way, because Claude Code substitutes a placeholder for it there. The syntax is also refused in fields that pass through a shell, namely shell-form hook commands, monitor commands, and MCP `headersHelper`.